**Seating charts and vendor emails need different repairs**

A wedding planning service forces tool calls in two places. In one, Claude calls `assign_seat`, and the arguments must match the tool's schema. In the other, a dummy tool exists only to make Claude summarize vendor emails as JSON. Both break on a Claude model without forced tool use, which rejects `tool_choice` types `tool` and `any` with a 400 `invalid_request_error` on the Claude API.

Each request moves to `tool_choice` `auto`, the default, and then the fixes diverge by goal. The seating feature cares about valid tool inputs, so it pairs `auto` with strict tool use, which keeps those inputs schema-valid. The email feature never wanted a real tool call; it wanted the response itself in a fixed JSON shape. Structured outputs is the feature for that purpose, and it takes over the dummy tool's job.